A script that runs Claude Code non-interactively with `-p`, or a program built on the Agent SDK, can detect a suspended Claude account from the structured error code. Signing in again with that same account won't help, since the hold belongs to the account rather than the login. The code that identifies this case in both non-interactive mode and the Agent SDK is `account_on_hold`.